Cache reads on Claude Fable 5.2 and Claude Mythos 5.2 cost 0.025 times the base input price. The term covers both cache hits and cache refreshes in prompt caching. With base input at $8 USD per million tokens, a cache read comes to $0.20 per million tokens. The multiplier is unchanged from Claude Fable 5.1 and Claude Mythos 5.1. Cache read pricing differs by model, so this figure shouldn't be assumed for others.